`IZoomSDKRendererDelegate` is the base class that the recording bot derives from to capture video in "High-Level Scenarios for Meeting SDK Linux", a guide in the partner-built Zoom plugin in the anthropics/knowledge-work-plugins repository. The subclass overrides `onRawDataFrameReceived(YUVRawDataI420* data)`, the callback that delivers each raw video frame. The bot sets up its video and audio subscriptions only once it has joined the meeting and started raw recording.

```cpp
// After joining and starting raw recording...

// Video subscription
class VideoRecorderDelegate : public IZoomSDKRendererDelegate {
    std::ofstream videoFile;

    void onRawDataFrameReceived(YUVRawDataI420* data) override {
        int width = data->GetStreamWidth();
        int height = data->GetStreamHeight();
        // ...
    }
};
```